**Q: I'm fairly new to IAM. When I create the AgentCore execution role by hand for the Long-Horizon Coding Agent demo, who is supposed to be allowed to assume it?**

The Bedrock AgentCore service is. A role's trust policy states who may assume the role, and LEARNINGS.md in anthropics/riv2025-long-horizon-coding-agent-demo gives one that allows the action `sts:AssumeRole` for the service principal `bedrock-agentcore.amazonaws.com`:

```json
{
  "Version": "2012-10-17",
  "Statement": [{
    "Effect": "Allow",
    "Principal": {"Service": "bedrock-agentcore.amazonaws.com"},
    "Action": "sts:AssumeRole"
  }]
}
```

You create the role with this policy between the two passes of the demo's CDK deployment on a fresh AWS account. Running `make deploy-infra` afterwards attaches the policies that the CDK stack generates.